**How to turn on SDK-based context compaction in the Anthropic Python SDK and log each event**

Context compaction replaces a long conversation history with a summary so that an agent can keep working. These steps follow the Claude Cookbook tutorial of November 24, 2025, which requires Python 3.11 or higher and Anthropic SDK 0.74.1 or later.

First, check the model. Server-side compaction is the recommended route for Opus 4.6. The SDK approach shown here is for older models, or for summarizing with a different, cheaper model.

Second, add `compaction_control` to the existing `client.beta.messages.tool_runner` call. Tools, prompts and the loop need no changes. The parameter's only required field is `enabled`, a Boolean that turns compaction on or off. Its optional fields are `context_token_threshold`, `model` and `summary_prompt`.

Third, watch the message count while iterating. A count lower than on the previous turn means that compaction occurred, and the summary text sits in the last content block of the last message. In the code, `client`, `MODEL`, `tools` and `messages` are the application's Anthropic client, model name, tool list and starting messages.

```python
runner = client.beta.messages.tool_runner(
    model=MODEL,
    max_tokens=4096,
    tools=tools,
    messages=messages,
    compaction_control={
        "enabled": True,
        "context_token_threshold": 5000,
    },
)

prev_msg_count = 0
for message in runner:
    messages_list = list(runner._params["messages"])
    curr_msg_count = len(messages_list)
    if curr_msg_count < prev_msg_count:
        print(f"Compaction: {prev_msg_count} -> {curr_msg_count}")
        print(messages_list[-1]["content"][-1].text)
    prev_msg_count = curr_msg_count
```

Update `prev_msg_count` on every turn, as the last line does, so that each comparison is against the turn immediately before.